**Q: Okay, possibly a silly question, but the Claude Tag call for fetching a Bundle Target wants some `btgt_` ID and I have no idea where people get that from. Do I make it up?**

You don't create it yourself; the Claude API hands it to you. Two Claude Tag endpoints return the Bundle Target identifier: Attach Bundle and List Bundle Targets. Save the `btgt_...` value when you attach the Bundle, or find it later by listing the targets. Then pass it as `target_id` to the beta Get Bundle Target endpoint, `GET /v1/organizations/claude_tag/bundles/{bundle_id}/targets/{target_id}`. A Slack channel or workspace identifier can't be used in its place.